"When can we finally delete the old bucket?" asks the finance lead of an online auction platform, whose listing assistant no longer needs its first Amazon S3 bucket. The bucket served as customer-owned storage for Enterprise Frontier Safeguards (EFS), a Claude Platform feature in beta.

Two conditions must both hold before the bucket, or Anthropic's access to it, goes away:

1. Everything in the bucket is past the retention period.
2. The bucket is no longer listed under **Storage destinations** on the Data retention page in the Claude Console, with **Organization** selected.

The rule is the same whether the team moved to a new bucket or stopped using its own storage altogether. The bucket shouldn't be expected to be empty at that point, because some objects stay in it afterward.